**Getting group information into Entra tokens for the bootstrap endpoint**

An administrator setting up Anthropic's Python bootstrap reference server for Claude in Office may find that the Entra ID tokens it receives say nothing about groups. This is the default behavior, and the information has to be switched on for the app. The path is *App registration → Token configuration → Add groups claim*, and what it enables is the `groups` claim that the server reads for membership.